Halfway through generating dialogue for a crime game, a narrative designer sees Claude Code stop writing and print this line:

```text
API Error: Output blocked by content filtering policy
```

She wonders whether her connection dropped. It did not: the Claude API's output content filter stopped the response that Claude was generating, and Claude Code is relaying message text that comes from the API.

She has two ways forward. The first is to rephrase her last message or take a different approach to the task. The second is to step back to a checkpoint, an earlier saved point in the session, from before the turn that triggered the block. To get there in Claude Code, she presses Esc twice or runs `/rewind`.